**Error codes of Get File Metadata**

The Claude API's beta Get File Metadata endpoint (`GET /v1/files/{file_id}`) can return four specific error codes, and every one of them arrives with HTTP status 400:

- `claude_code_key_creator_not_member`
- `cmek_key_disabled`
- `cmek_key_network_blocked`
- `organization_on_hold`

The list is not the full set of possible failures, because the endpoint, like any method of the API, can also return the general HTTP errors.